**Pre-launch review: can this deployment use permission policies?**

Work through four checks before you rely on permission policies, the settings (`auto`, `always_ask`, `always_allow`) that govern which tool calls a Claude Managed Agents agent may run.

**1. Is the API right?** The supporting API is Managed Agents. Policies are always on there, with beta status.

**2. Do requests carry the header?** They need `managed-agents-2026-04-01`. Claude Platform uses beta headers to give access to experimental features and new model capabilities ahead of their inclusion in the standard API. Changing models does not remove the requirement, since permission policies are in beta on every model.

**3. Is the platform covered?**

| Platform | Status | Models |
| --- | --- | --- |
| Claude API | Beta | All |
| Claude Platform on AWS | Beta | All |
| Claude Models on Google Cloud (Anthropic managed) | Beta | All |
| Amazon Bedrock | Beta | All |

Claude Platform on AWS and Amazon Bedrock are separate entries, so note which one you use.

**4. Does any toolset arrive without a policy?** In the API, the agent toolset defaults to `always_allow` and MCP toolsets default to `always_ask`. Amazon Bedrock fills the gap differently: a request that omits the policy for an agent toolset or an MCP toolset gets `auto` on that toolset, and where `auto` isn't available it gets `always_ask`. If your approval code was written around one set of defaults, state the policy explicitly in the agent's `tools` configuration.